**Secret store down right after a successful refresh**

Your secret store rejects a write just after `auth.claude.com` issued new tokens. Anthropic's Linked billing refresh sample (Claude Platform OAuth beta) responds by trying the write again, never by repeating the refresh. If the function still fails, the tokens travel on the error, and you can store them yourself in Python:

```python
try:
    refresh_connection(connection_id)
except RefreshOnHoldError as error:
    if error.new_tokens is not None:
        save_tokens(connection_id, error.new_tokens)
```

Don't use the handler to refresh again. The field is `new_tokens` in Python, `newTokens` in TypeScript, Java and PHP, and `NewTokens` in C# and Go.